**Dispatch defaults for `claude agents`**

Dispatch defaults are flags you pass when opening Claude Code's agent view, the research-preview screen for background sessions. Any of `--permission-mode`, `--model`, `--effort`, or `--agent` sets a default for every session you dispatch from that view:

```bash
claude agents --permission-mode plan --model opus --effort high
```

In this position `--effort` accepts the same values as the top-level `--effort` flag, and that includes `ultracode`.